Underwriters at a crop insurer use a Java assistant that runs a weather-risk model. One run takes about six minutes, and they want to keep asking about other policies meanwhile.

With async tools on the Claude Messages API, Claude can answer the user's next message while a slow tool runs. The Java service replies to the model-run call immediately with a running `tool_result`, and a later `tool_result` for the same call carries the outcome. The wait tool has to be in `tools`: Claude calls it when it has nothing else to do or say, and the service performs the wait, since the API measures no timeout. The Java SDK forms are:

```java
// client with 10 retries
AnthropicOkHttpClient.builder().fromEnv().maxRetries(10).build()

// wait tool
ToolUnion.ofWaitTool20261101(WaitTool20261101.builder().maxWaitSeconds(600L).build())

// on ToolResultBlockParam.builder()
.status(ToolResultBlockParam.Status.RUNNING)
```

The retry count helps the loop outlast a short API overload. One block can't hold both `status` and `is_error`.